An account manager must tell an advertiser exactly why a creative was rejected, and "the system said no" won't do. In the content moderation pipeline of the Claude Cookbook guide "Content policy enforcement with Claude", the verdict is a plain Python function call over the rules, the fields that Claude extracted, and a placement context dict:

```python
print(
    evaluate(
        active["rules"],
        fields,
        {"country": "US", "state": "NJ", "channel": "display", "advertiser_tier": "managed"},
    ).explain()
)
```

`active` is the ruleset in use. The explanation states the decision and names the policy clause of every rule that fired. Each assertion shows expected versus actual, as in `state eq 'NJ'  (actual: 'NJ')`, and the rules that were out of scope are listed too. The manager can quote the failing line to the advertiser.